mcp-server-fhir, the FHIR connector in the anthropics/healthcare repository, runs as a subprocess on the user's own machine. FHIR API traffic therefore travels directly between that process and the EHR (electronic health record system). Tool results follow a second path: once returned to the calling agent, they become part of that agent's conversation with its LLM provider. The README says to handle that leg under the appropriate agreement for the deployment, and it states that it is not compliance advice.